# Design note: Claude Desktop on 3P on a Windows virtual desktop pool

**Context.** Claude Desktop on third-party (3P) runs a virtual machine on the device for tasks, in which Claude works with the user's files and tools. On virtual desktop infrastructure, that means one virtual machine inside another, since Windows already runs virtualized.

**Virtualization.** Claude's virtual machine needs working hardware virtualization and, on Windows, the Virtual Machine Platform optional feature. In a pool, it starts only where the hosting platform exposes nested virtualization to the Windows virtual machine. We will run the readiness check on one desktop in each pool. This standalone program verifies virtualization, the optional feature and the Windows system requirements. Its Linux coverage differs: on Linux (beta) it verifies required packages, device access and CPU architecture, and leaves the distribution and version unchecked.

**Disk.** Each desktop gets 20 GB or more free on the drive that holds the application-data directory, the recommendation for Windows and macOS (Linux is 25 GB or more). Falling under roughly 16 GB risks the app refusing to download the virtual machine.

**Page file.** At the moment the virtual machine starts, free memory plus free page file should total at least 4 GB. If the readiness check warns about this, the remedies are a larger page file or fewer open apps.

**Certificates.** For pools where Windows policy disables automatic root certificate updates, each desktop needs DigiCert Trusted Root G4 or DigiCert Assured ID Root CA in the Local Machine Trusted Root Certification Authorities store. Without either, installation ends with `0x800B010A`.

**Profiles.** Desktops that reset at sign-out will keep each user's Windows profile.